**Which advisor should I pair with Claude Sonnet?**

*We use Sonnet for complex multistep tasks. Surely adding a bigger model as an advisor just inflates the bill?*

Not necessarily. Running Sonnet on complex tasks is one of the configurations that the Claude API advisor tool (beta) fits well. Sonnet stays the executor, the model that generates most of the output, and it consults a higher-tier advisor model for a plan or correction. Your choice of advisor depends on the goal. An Opus advisor keeps total cost similar or lower, for example `claude-opus-5-6` advising `claude-sonnet-5`. Claude Fable 5.2 as the advisor maximizes the quality lift. Since outcomes vary by task, compare cost and quality on your own workload before settling on either one.